Two chores come up when testing a prompt for Claude: producing cases to try it on, and judging its results against those of another prompt. Anthropic addressed both in the Developer Console on July 9, 2024. For the first, Claude could automatically generate test cases for a prompt. For the second, outputs from different prompts could be viewed side by side, in what Anthropic named output comparison mode.